**The user profile ID stays, whoever pays**

The user profile ID names the customer on a Claude API request in Linked billing (Claude Platform OAuth, beta). It travels in the `anthropic-user-profile-id` header, which the Python SDK sends from its `user_profile_id` parameter. An operator who pays for a request itself keeps sending this ID. The part that changes is `billing_policy`, the body field that picks the payer: leave it out, or send `{"type": "billing_policy", "bill_to": "self"}`. If Anthropic has limited the operator's organization to billing customers, the Claude API refuses such requests with `linked_billing_required`.